**Foundry requests failing after a managed settings change**

If Claude Code's requests to Microsoft Foundry fail on a computer whose managed settings carry a Foundry key (`ANTHROPIC_FOUNDRY_API_KEY` or `ANTHROPIC_FOUNDRY_AUTH_TOKEN`), check whether those settings name both a resource and a base URL. That combination breaks Foundry requests. While aligning the computer with an Enterprise Admin Console connection, keep only one of the two variables: `ANTHROPIC_FOUNDRY_RESOURCE` for the resource or `ANTHROPIC_FOUNDRY_BASE_URL` for the address.